A developer at an insurer sends satellite images to Claude on Google Cloud's Vertex AI with the line "provide a fire risk score" and cannot tell how the numbers were reached.

The Claude Academy course's fire risk example replaces that line with a five-step prompt: residence identification, tree overhang analysis, fire risk assessment, defensible space identification (the property's overall vegetation structure), and a rating with defined criteria:

- 1 (Low Risk): no branches overhanging the roof, good defensible space
- 2 (Moderate Risk): overhang under 25% of the roof, some separation between canopies
- 3 (High Risk): 25-50% overhang, connected canopies, multiple points of vulnerability
- 4 (Severe Risk): overhang above 50%, dense vegetation against the structure

The prompt asks for one summary sentence per step, with the numerical rating as the final response. Tested on a heavily tree-covered property, Claude correctly returned "3 (High Risk)" because of significant overhang and connected canopies.